A developer building an automated bug-fixing service on Claude Managed Agents keeps adding print statements to see what the agent is doing. She wants to see each shell command and each reply as it happens, without writing a viewer of her own.

The Anthropic Console already provides one. Every Managed Agents session, meaning one running agent instance inside an environment, has a live trace view where tool calls and messages stream in real time. Its address follows this pattern:

```
https://platform.claude.com/workspaces/{workspace}/agents/sessions/{session_id}
```

Her code should print this URL immediately after creating the session, so she can click through and watch the work unfold. `{session_id}` is the new session's `id`. `{workspace}` is the workspace that her API key belongs to: `default` if that is the organization's Default workspace, and the workspace's ID in every other case.